Seating two hundred wedding guests takes a planning agent many steps: Claude reasons, fetches the guest list, checks table sizes, then pulls meal choices. Only afterward does the couple type a comment. The developer asks where in this flow cached context could be lost.

In a Claude API tool-use loop with thinking and prompt caching, user messages that contain only tool results keep the cache valid, so the lookups are safe. The couple's typed comment is a non-tool-result user block, and the outcome there depends on the model.

Claude Opus 4.5 and later Opus models, Claude Sonnet 4.6 and later Sonnet models, Claude Haiku 5.5, and every Claude Fable and Claude Mythos model keep prior thinking blocks by default, and the cache stays valid. Other models strip all previous thinking blocks from context at that point, which invalidates the cache.